Yuki put her hook rules in a settings file on a remote Mac build machine, yet Claude ignores them there. The machine is also under device management, and her company delivers Claude settings centrally.

In a Claude Desktop SSH session, Claude Code reads the remote machine's managed settings. When there are server-managed settings, or a mobile device management (MDM) policy for Claude Code on the machine, Claude Code by default selects one managed source by rank and ignores most keys in lower-ranked sources. To apply every managed source, Yuki sets this in the highest-ranked source that she deploys:

```json
{
  "managedSourcesBehavior": "merge"
}
```

Because the build machine has an MDM policy, she sets the key there too, since a session can run without the server-managed settings. Before deploying, she should check Claude Code's guidance on composing every managed source, which says when merging is safe.